**`CLAUDE_CODE_PROJECT_DIR_NAME`**

`CLAUDE_CODE_PROJECT_DIR_NAME` determines the folder name under `projects/` where Claude Code session files are found, when it is set beside `CLAUDE_CONFIG_DIR`. That name takes the place of the encoded working directory, which is the absolute path with non-alphanumeric characters replaced by `-`. With the Claude Agent SDK, the variable requires TypeScript Agent SDK v0.3.234 or later, or Python Agent SDK v0.2.140 or later.